A call-center quality tool scores conversations all day for a retailer, which wants the charges moved to a different Claude account that it owns. The developer plans to disconnect now and email the approval link afterward.

That order could leave the retailer without service for hours. In Linked billing (Claude Platform OAuth, a beta that might not be suitable for production use), moving a customer to another Claude organization means unlinking and linking again. Requests that bill the customer are refused from the unlink until you exchange the code of an approval for the new organization.

Begin only when a person with the Admin or Billing role in the new organization is ready to approve. Then unlink, send them to approve with the same user profile and scope, and exchange the code.